**Why set Claude Desktop retention periods to 3650 days?**

A period of 3650 days for each of the three retention settings is how Claude Desktop administrators preserve sessions that a deprecated hold has been protecting. The values go into whichever configuration sets the periods, plus each per-group policy that sets any of them. Where a configuration server or the Enterprise Admin Console is used, the change belongs there and not in the device profile. Only once devices have the new periods should the hold key be removed. That key is `sessionRetentionHold`, deprecated in v4.16336.0 on 2026-11-03.